**Q: I've heard the Zoom Contact Center skill in the Zoom plugin has a scenario for getting mobile users back into a dropped video session. True? What other scenarios sit near it?**

True. The `build-zoom-contact-center-app` skill, in the partner-built Zoom plugin of the anthropics/knowledge-work-plugins repository, lists a rejoin flow for dropped video engagements on mobile among its high-level scenarios.

Next to it are two more. One is campaign-driven channel selection, where the channels are chat, ZVA, video and scheduled callback. The other is a Smart Embed CRM softphone with postMessage event contracts. These three are part of a list of six scenarios, and the skill refers readers to `scenarios/high-level-scenarios.md` for the details.